Most requests from a Go quiz generator for driving schools go to Claude with the company's API key, but previews for partner schools must carry a partner token. The existing code attaches the token to that one call and strips the key header next to it.

In the Go SDK v2 (API version `2026-10-21`), a credential option passed on a request replaces the client's credential for that request. `option.WithAuthToken` works alone, and `option.WithHeaderDel("X-Api-Key")` is no longer needed beside it:

```go
// Before
client.Messages.New(ctx, params,
	option.WithAuthToken(token),
	option.WithHeaderDel("X-Api-Key"))

// After
client.Messages.New(ctx, params, option.WithAuthToken(token))
```

Delete the old line and don't rewrite it to remove `Authorization`, because that would remove the token. The replacement covers that request only, so other calls keep using the client's key.